**Where can a system message go in Claude's `messages` array?**

*Valid positions for `role: "system"` inside `messages`? Anywhere?*

Not anywhere. In the Claude Messages API, a mid-conversation system message with content (`text`, `tool_addition` or `tool_removal` blocks) has to satisfy one condition on each side.

- **Before it:** the preceding message must be a `user` turn, or an `assistant` turn that ends in a server tool result. A `user` message holding `tool_result` blocks qualifies.
- **After it:** either nothing follows, or the next message is an `assistant` turn.

So user, system, assistant is a valid order, and so is user, system at the end of the array. The order user, system, user is rejected with a 400 error. These rules apply on models that support the feature, such as Claude Opus 5.6.